**Scanning model activations during screen control**

To detect prompt injection and similar activity, Anthropic says its system looks inside the model: it automatically scans the model's activations whenever Claude is operating the user's computer. Anthropic describes this as part of a set of safeguards meant to minimize risk. The scanning belongs to computer use, the feature in Claude Cowork and Claude Code that lets Claude point, click and navigate the screen.